The cross-check in the `material-contract-schedule` skill (corporate-legal plugin, anthropics/claude-for-legal) is run before the schedule is delivered, and it tests the list in two directions. Completeness means that every contract which met a prong, one of the criteria in the purchase agreement's Material Contract definition, is on the schedule. No over-disclosure means that a contract meeting no prong is left off. The skill explains the second test with the words "it's a rep, not a data dump," a rep being a representation in the purchase agreement.